Reviewing a teammate's pull request, Sofia notices that the reply to an Artifact removal contains the same identifier twice under different names. The new code reads the shorter name, and she wants to know whether the choice matters.

The code calls the Claude Compliance API's Delete Code Artifact endpoint, `DELETE /v1/compliance/apps/code/artifacts/{artifact_id}`, which permanently deletes a Code Artifact. In its response, `id` is deprecated and `code_artifact_id` is the field to use:

```json
{
  "code_artifact_id": "cart_xyz789",
  "id": "cart_xyz789",
  "type": "code_artifact_deleted"
}
```

Because `id` always has the same value as `code_artifact_id`, switching fields changes nothing about the data the code receives, and there is no need to compare the two. Sofia can ask her teammate to read `code_artifact_id` in place of `id` before the change is merged.